**`installed_plugins.set-aside` and `installed_plugins.unreadable` files**

`installed_plugins.set-aside.<date>.<hash>.json` and `installed_plugins.unreadable.<date>.<hash>.kept` are dated copies that Claude Code keeps under the plugins root, which is `~/.claude/plugins` unless `CLAUDE_CODE_PLUGIN_CACHE_DIR` is set. They relate to `installed_plugins.json`, the record of installed plugins. Claude Code keeps them before it drops install records that no version of Claude Code can use, or before it rebuilds an `installed_plugins.json` that is unreadable. The copies are temporary and age out on the `cleanupPeriodDays` schedule.